# Briefing: Identity and Role Fields for Anthropic Service Accounts in Terraform

**Subject.** The Anthropic Terraform provider, in public beta, has a data source called `anthropic_service_accounts`. Each service account it returns in its `items` list carries fields that say which account it is and what organization-level role it holds.

**Identifying an account.** Three String attributes serve this purpose. An admin picks the `name`, which is a slug identifier. The `id` holds the tagged ID of the service account. The `description` field is optional and takes free text.

**The role.** The `organization_role` attribute reports the service account's org-level role. Two values are available:

- `"admin"`
- `"developer"`

**How the role relates to `org:admin` tokens.** The provider's documentation of `organization_role` states: "A token with `org:admin` scope can do only what the service account's roles allow." The scope on a token therefore does not extend a service account beyond its roles, and the roles set the limit on what such a token can do.

**Where `org:admin` rules live.** The same description says: "Rules granting `org:admin` are managed in the Console." The `anthropic_service_accounts` data source reports each account's `organization_role` as a read-only value, and the rules that grant `org:admin` are handled in the Console.

**A short listing.** This configuration pairs each account's slug with its role:

```hcl
data "anthropic_service_accounts" "all" {}

output "roles" {
  value = [for sa in data.anthropic_service_accounts.all.items : "${sa.name}: ${sa.organization_role}"]
}
```